Tool names referring to actions (`list_actions`, `execute_action`), connectors (`get_connectors`, `get_connector_authorization_url`, `get_connector_connect_info`) and custom fields (`get_custom_fields`, `create_custom_field`) appear together on one claude.com marketplace listing, alongside `get_data`, `get_fields`, `get_options` and `upload_files`. They belong to Windsor.ai for Paid Media, the plugin that handles PPC and paid social advertising from a Claude chat.